Putting many users' sessions in one self-hosted Claude Managed Agents environment (beta) means a single credential can reach them all. For untrusted code, an approach worth considering is one workspace and one environment per trust boundary, for example per user. It works because the credential covers only its own environment's work queue. That credential is the environment service key, `ANTHROPIC_ENVIRONMENT_KEY`. Workers on cloud platforms use platform credentials instead; on Claude Models on Google Cloud (Anthropic managed), the worker's IAM role spans every workspace in the project, so isolation there takes separate projects.